A user of Claude Desktop on 3P with Microsoft Foundry may see a short verification code in the app while the Microsoft sign-in page opens in the default browser. The code has to be typed into that browser page, and the user then approves access. This behavior means that the administrator either left `inferenceFoundryAuthFlow` unset or gave it the value `device-code`, both of which select the device-code flow for Entra ID sign-in.